Four plugin-related needs map to four keys in Claude Code managed settings. Adding your organization's own text to the end of the plugin trust warning calls for `pluginTrustMessage`. Choosing which marketplaces may have their plugins suggested in the terminal calls for `pluginSuggestionMarketplaces`. Banning particular marketplace sources is done with `blockedMarketplaces`, and governing which sources users can add and install plugins from is done with `strictKnownMarketplaces`. None of the four works from a user or project settings file.